`call(input)` is the method on an `Anthropic::BaseTool` subclass that implements a tool for the beta tool runner in the Claude API's Ruby SDK. Parameters are read as methods on the input object, such as `input.a` and `input.b`. The method can return its result as a string, using `.to_s` for a number or `JSON.generate({...})` for structured data. Each definition below belongs to a separate tool class.

```ruby
# sum tool
def call(input)
  (input.a + input.b).to_s
end

# weather tool
def call(input)
  JSON.generate({temperature: "20°C", condition: "Sunny"})
end
```